Standard positions, acceptable ranges and escalation triggers are what an in-house legal team writes down when it sets up the Legal plugin from the Claude marketplace. The team records them in a local settings file. Together these definitions make up what the plugin's listing calls the playbook, the configuration that contract review with `/review-contract` is measured against.